Task 5 (Report Assembly) of the initiating-coverage skill, in the equity-research plugin of Anthropic's financial-services repository, sets two density measures for the final report. The report should be text-dense, with charts appearing every 200-300 words. Its quality standard defines "Dense" as 60-80% page coverage with text and visuals on every page of the DOCX document.